The medical director of a regional health plan has watched a colleague demonstrate Claude reviewing a sample case. He asks whether the same setup could start approving and denying live requests next week with nobody checking the output.

The README of Anthropic's Claude for Healthcare plugin rules that out. It marks the plugin as experimental: everything in it is under active development and is provided as-is for evaluation against test or sandbox systems. The README states that the plugin "is not validated for clinical use, not a medical device, and should not drive patient-care or coverage decisions without qualified human review." Approving or denying a request is a coverage decision, so it falls under that warning. What his team can do is evaluate the plugin's skills against a test or sandbox system.